The Tools tab in MCP Inspector version 2 lists the tools that an MCP (Model Context Protocol) server provides, and it does so without a "List Tools" button. Version 1 of this browser-based inspector from the Python MCP SDK required clicking "List Tools" to see them. The `mcp dev` command now starts version 2.